`DELETE /v1/files/{id}` is the Claude Platform Files API request that deletes the file identified by `{id}`. It is one of the operations for managing files used with Claude Managed Agents. The path is the same one that Get Metadata uses, so the HTTP method makes the difference: `GET` reads metadata and `DELETE` removes the file. The SDK's beta namespace offers it as follows (TypeScript-style syntax):

```ts
client.beta.files.delete(id)
```